**If I destroy a Claude Tag channel resource and re-add it tomorrow, does Claude's memory come back?**

I'd like to tear it down and rebuild it, the way I treat most Terraform resources.

**Answer:** No. Destroying an `anthropic_beta_claude_tag_slack_channel` resource removes the Slack channel from Claude Tag, and a removal can't be undone. The channel's settings, sessions, memory and other Claude Tag data are deleted. That holds even when Terraform didn't set the channel up, such as a channel that someone else configured and you later imported.

Two gentler options exist. A `removed` block with `destroy = false` ends Terraform's management and keeps the channel in Claude Tag. Setting `enabled = false` in the resource's `settings` turns Claude off. This applies to the Claude Tag API beta, which only Claude Enterprise organizations can use.